**Q: So I got my Ruby client connected to an MCP server, great! But how do I see what the server can do, and how does Claude find out? Do I hand-write the tool definitions?**

You don't need to write them yourself. With the Ruby `mcp` gem, a connected `MCP::Client` exposes the Model Context Protocol server's tools through its `tools` method. To print their names:

```ruby
tool_names = @mcp_client.tools.map(&:name)
```

To give them to Claude, map each tool into a hash with a name, description and input schema:

```ruby
available_tools = @mcp_client.tools.map do |tool|
  { name: tool.name, description: tool.description, input_schema: tool.input_schema }
end
```

In both snippets `@mcp_client` is the connected client. The MCP client tutorial passes `available_tools` along when it calls Claude.